Five levels, `low`, `medium`, `high`, `xhigh` and `max`, express how hard Claude works on each inference call of a Claude Managed Agents agent. An agent saved without a level gets the default for its model at save time, so a level is never missing. Terraform shows each level as a nested attribute under `model.effort` in the Anthropic provider's `anthropic_beta_agent` data source.

```hcl
output "effort_high" {
  value = data.anthropic_beta_agent.lookup.model.effort.high
}
```